The Zoom API named Get a user is listed under several classic OAuth scopes, among them `user:read` with its 15 APIs and `user_profile` with five. One scope is associated with Get a user and nothing else. In the Zoom plugin's reference of classic scopes, in the anthropics/knowledge-work-plugins repository, that one-API scope is described as "View user info" and is named `user_info:read`.